Tomasz teaches an evening course on building .NET apps. His handout tells students to pull the Claude client code from GitHub and add it to their solutions by hand, and the class loses time on setup every term. The Anthropic C# SDK can be installed as a package instead. Version 10.0.1, released on 2025-11-18, renamed the C# package to `Anthropic` and enabled publishing to NuGet, the package registry for .NET. The same release updated the README to cover NuGet instead of just GitHub. Tomasz can replace the manual steps with one instruction: add a reference to the NuGet package named `Anthropic`. Handouts or project files written before 10.0.1 may use the earlier package name and need the new one.